Terms and dates that investment platforms don't expose often appear in a fund's own paperwork, such as quarterly letters, K-1s, subscription agreements and capital call notices. Where the firm has a document store connected, an advisor is offered a search of it for those papers. The brief does not wait on this: a missing store or an empty search earns a single line and the work continues. That optional search is part of alts-brief, a skill in the Claude for Financial Advisors plugin from Anthropic.